Pro, Max, Ultra, and Team plan users of Claude Code never see the auto mode classifier charge notice. That notice tells a user that the server's checks aren't reaching the session, so Claude Code is making its own classifier requests instead. Its text is:

```text
We're changing auto mode to no longer charge for classifier requests in Claude Code. However, this session isn't eligible.
```